**Skipping hand-written action parsing**

Python and TypeScript developers do not need to begin a desktop agent by writing their own code to decode Claude's requested actions and assemble the matching results. Both steps are covered by a helper in the Claude API SDKs for those languages, the computer toolset class. Start there when adopting computer use, and keep in mind that the class has beta status.